**When `$.audio.play` clips are skipped**

`$.audio.play`, the audio call available to Claude Code mods, doesn't always produce sound in a cloud session in the Desktop app's Code tab. A clip is skipped if it starts while the window lacks focus, or while a permission prompt or question is waiting for an answer. Looping clips are the exception and aren't skipped. To hear a skipped clip, click in the window or respond to the prompt, and then trigger the clip again.